Whether a project uses Claude Platform on AWS, Claude Models on Google Cloud (Anthropic managed), Amazon Bedrock, or the Claude API, agent sessions are available to it at beta level. The feature that provides them is Claude Managed Agents. Its beta header combines the product name with a date written as year, month, and day:

```text
managed-agents-2026-04-01
```